The `ant__` prefix is not allowed at the start of a custom tool name in self-hosted Claude Managed Agents releases after 0.17.0. An agent that has such a tool can't start sessions. To fix it, rename the tool in a new agent version, then point coordinators and clients to that version. Clients should handle both the old name and the new name until the existing sessions end.